**The `name` field of `OrganizationInfo`**

`name` is a string field that holds the name of the organization. It belongs to `OrganizationInfo`, the object that the Claude API endpoint `GET /v1/organizations/me` returns for the organization associated with the authenticated API key. The field sits beside two others in that object, `id` and `type`. With a placeholder value, it appears in a response as:

```json
"name": "Organization Name"
```